**Doing a dependency review and `anthropic` is in the lockfile. What is it, what can it do, and which clouds does it work with?**

That package is the Anthropic Python SDK, a client library that Python applications use to call the Claude API. It handles synchronous calls, asynchronous calls and streamed responses.

It also integrates with five cloud platforms:

- Amazon Bedrock
- Claude Platform on AWS
- Claude Models on Google Cloud (Anthropic managed)
- Claude Models on Google Cloud (Google managed)
- Microsoft Foundry

The two AWS entries are separate integrations, and so are the two Google Cloud entries. Each of those four has its own pip extra, while Microsoft Foundry support ships in the base package.